Showing a Claude conversation to someone who has never signed up for Claude is possible on Free, Pro, Max, and Ultra plans. The recipient gets a read-only snapshot of the chat, with no account needed and no way to carry the conversation on from that page. Access depends only on having the address, so anybody else who obtains it can read the snapshot too. The feature that does this is sharing the chat with a public link.